**Claude Opus 5.5 and Claude Fable 5.1: price-driven gains**

Compared with Claude Opus 5, Claude Opus 5.5 charges less per token on the Claude Platform, and the reduction is largest for cache reads, the prompt tokens served from the prompt cache. Claude Fable 5.1 follows a similar pattern in the frontier tier. In Anthropic's model upgrade comparison on a 478-problem SWE-bench Pro subset, priced as a customer's organization is metered, most of Fable 5.1's measured saving came from its lower cache-read price. Each model has its own cache-read price.